A build engineer at a furniture retailer, Tomasz, is moving his team's GitHub code assistant from Anthropic's own API to a cloud provider. His current setup passes a key stored as a repository secret, and he wonders whether the cloud providers are set up the same way.

They are not. In Claude Code Action (`anthropics/claude-code-action`), the GitHub action that lets Claude answer questions and implement changes on PRs and issues, Amazon Bedrock, Google Vertex AI and Microsoft Foundry use OIDC (OpenID Connect) authentication exclusively. The `anthropic_api_key` input appears in the documentation's example for the direct Anthropic API, the default method.

For any of the three clouds, Tomasz follows the OIDC pattern in the documented workflows: a cloud login step (`aws-actions/configure-aws-credentials@v4`, `google-github-actions/auth@v2` or `azure/login@v2`) runs before the action, and the workflow grants `id-token: write`.